**Q: My app can't connect to an MCP server and I'm stuck. I was about to hop into the MCP Discord and ask for help, since that's the support forum, right?**

That isn't what it's for. According to SEP-994, the Model Context Protocol (MCP) communication proposal created on 2025-07-17, the MCP Discord server is designed for MCP contributors and is not intended for general MCP support.

The server hosts real-time and ad-hoc discussion among people contributing to the project, such as SDK and tooling development or guidance on how to contribute. A troubleshooting question about your own app falls outside that purpose. If you turn up an actual bug in the project that you can reproduce, SEP-994 directs bug reports to GitHub Issues.